A build engineer named Tomasz has written a small script that should run automatically on a Claude Code event. Before he hands it to twelve teammates, he wants to know that the configuration is well formed and that the script behaves.

Scripts like his are hooks, and the hook-development skill in the plugin-dev plugin ships three utilities for checking them:

```bash
# Validate hooks.json structure
./validate-hook-schema.sh hooks/hooks.json

# Test hooks before deployment
./test-hook.sh my-hook.sh test-input.json

# Lint hook scripts for best practices
./hook-linter.sh my-hook.sh
```

Each covers a different question. `validate-hook-schema.sh` checks the structure of `hooks.json`. `test-hook.sh` takes the hook script and a sample input file, so Tomasz can try the hook before deployment. `hook-linter.sh` reads the script itself and lints it for best practices.